The firmware team at a smart-thermostat maker stops its release-notes agent and assumes that every door closed at that moment. The agent pushes to Git, calls outside services with stored credentials, and saves notes for later sessions.

After a pause on a self-hosted Claude Managed Agents server, each of those paths closes on its own clock. Git transfers through the server end within about 10 seconds. The egress gateway, which carries the sandbox's outbound traffic, can send credentials for 1 minute and keep connections for 2 minutes. Memory stores stay exposed longest: the worker's token can write to them for up to an hour, even when the agent's status reads `paused`.

To cut Git and gateway traffic off sooner, the team stops the sandbox. For the saved notes, it completes all the steps to stop the sandbox and then audits the memory changes.